**Working out who is behind a piece of Claude Tag work**

The answer depends on whether the work is a one-off action or a routine. No log in Claude Tag lists each task next to the person who requested it, so an individual action is traced through its attribution; a pull request, for example, links back to the Slack thread it came from. Routines set up in channels do record their author. An Owner of the Claude organization opens the Activity page, goes to Scheduled work, chooses View details on the routine, and reads the Created by field.